**When a live preview is shorter than the final message**

Streamed text from a Claude Managed Agents thread can cut off partway, or never appear, when the service is under load. This is expected in the `managed-agents-2026-04-01` beta, since deltas are sent best-effort. Use the preview for display only, and keep the full text from the event that follows it, the buffered `agent.message`. Code that checks a preview against that final event should first test that both have the same id (`snapshot.id == ev.id` in Python, with `snapshot` the accumulated preview and `ev` the final event), because a message whose deltas were all shed has no preview.